A choir director complains that late arrivals to online rehearsals interrupt the singing with kitchen noise. She asks the app's developer to have members enter able to hear everyone, with their faces visible and their microphones silent.

In the Zoom Video SDK for Windows, the starting media state is part of `ZoomVideoSDKSessionContext`, the structure given to `joinSession`. Its `videoOption` field is a `ZoomVideoSDKVideoOption`, whose boolean `localVideoOn` starts with video on. Its `audioOption` field is a `ZoomVideoSDKAudioOption` with two booleans: `connect` connects to audio, and `mute` starts muted. Because connecting and muting are separate fields, a member can be connected and muted at once.

```cpp
context.videoOption.localVideoOn = true;
context.audioOption.connect = true;
context.audioOption.mute = true;
```

These options are described in the Windows API reference of the partner-built Zoom plugin in Anthropic's knowledge-work-plugins repository.